A reviewer reading a contract memo should be able to see which playbook shaped it, and a review should not go ahead when the needed playbook is empty. Anthropic's commercial-legal plugin keeps two in its config, headed `### Sales-side playbook` and `### Purchasing-side playbook`. The output names the side used, and a side showing `[Not configured]` halts the review until the user runs `/commercial-legal:cold-start-interview --side <side>`. Both rules are instructions to Claude in the vendor-agreement-review skill.